Two engineers at a travel booking startup have argued for an afternoon about whether their model tests score itinerary answers fairly. Neither has launched the suite since a former teammate last touched it.

Anthropic's eval-audit-and-sweep skill, in the anthropics/cwc-workshops repository, suggests a cheap first move for a case like theirs. Before auditing an eval (a suite of tasks that scores a model) any further, its audit guide says to consider running it once end-to-end on the cheapest available model, or to search for results from previous trials. The guide explains that a surprising number of eval-quality discussions turn out to be about code that does not currently run. One inexpensive pass would show the two engineers whether their suite works at all before they debate its scoring.